`EnvironmentFile=` and `secretKeyRef` are the two ways to supply a corporate egress proxy URL that contains a password to Claude Code's self-hosted Agent Proxy. Under systemd on a VM, put the URL in an `EnvironmentFile=` file that only root can read. In Kubernetes, read the URL from a Secret with `secretKeyRef`. Both apply when the password is part of the URL itself.